`subscribeWithView` in the Zoom Video SDK for Windows returns error 2 when the video wasn't ready at the moment of subscribing, according to the Zoom plugin's "Common Issues" guide. The fix is to move the subscription out of the `onUserJoin` callback and into `onUserVideoStatusChanged`. There, the app calls `subscribeWithView` on a user's video canvas only when that user's video pipe reports `isOn` as true.

```cpp
void onUserVideoStatusChanged(..., userList) override {
    for (auto user : userList) {
        if (user->GetVideoPipe()->getVideoStatus().isOn) {
            user->GetVideoCanvas()->subscribeWithView(hwnd, ...);
        }
    }
}
```